**Async streaming in the Anthropic Python SDK? And what about PHP?**

*Our backend is async Python, with a TypeScript frontend service and one old PHP app. Can all three stream Claude responses?*

All three can stream responses from the Claude Messages API. The Anthropic Python SDK allows both sync and async streams, so your async backend doesn't have to fall back on a synchronous stream. Both the Python SDK and the TypeScript SDK offer more than one way of streaming, and each SDK's own documentation describes the options.

For the PHP app, the Anthropic PHP SDK provides streaming through `createStream()`. That is the method to call when you want the response delivered incrementally.